**Reaching every Claude Code version with a plugin hint**

To emit a `<claude-code-hint />` plugin recommendation for users on any Claude Code version, a CLI needs a signal that all versions provide in Bash tool, PowerShell tool and hook commands. The cost of that breadth is that the same signal exists in the integrated terminals of IDE extensions, where a person typing the command by hand also causes the tag to print. The environment variable with this reach and this drawback is `CLAUDECODE`, which Claude Code sets to `1`.